A developer at a small education startup was looking at a large index of scholarly papers and had two questions before relying on it: under what terms is the data offered, and who keeps it running?

For OpenAlex, the open index of scholarly research that has a connector on the Claude marketplace, the listing answers both. The data is licensed CC0. The organisation that maintains it is OurResearch, which is a nonprofit. The same listing describes the index as free and open, covering more than 250 million works and 100 million+ author profiles. When the developer writes up the options for her team, she can record CC0 as the license of OpenAlex data and OurResearch as its nonprofit maintainer.